A backend engineer must move a big library from one programming language to another and worries about proving that the new version behaves like the old one. Ben Lafferty, a Staff Engineer on Shopify's Assistants team, tried a job of this kind during early access to Claude Opus 4.6. He had the model port a large library from TypeScript to Ruby for an internal prototype. In Anthropic's February 9, 2026 article he described how Claude Opus 4.6 went about it: "It created a shim to run against the existing test cases in the repo, then ported over almost the entire spec in one shot while validating against the original test set." The shim let the repo's own tests check the port.